`"thread": {"type": "create"}` does more than open the first turn of a Claude API message thread (beta, header `message-threads-2026-08-12`). It is also how you apply new settings to a conversation already in progress. The create-only fields (`system`, `tools`) and the fixed fields (`model`, `tool_choice`, `thinking` and others) cannot be changed by a continue request, the kind that sends only new messages. To use different values, upload the whole conversation in a fresh create request with those values, then continue from the `id` of its response.